**Q: I assumed that letting a script fetch my pages would speed up the fetching itself. Isn't that the whole point of programmatic tool calling on the Claude API?**

Not in the measured case. Programmatic tool calling has the model write one script that makes the tool calls from a code execution container. In the payout-summing demo of the November 2026 Claude latency cookbook (Claude Opus 5.5, medium effort), fetching pages was 9.5 seconds slower from the script, 26.8s versus 17.3s, because those requests include writing the script. The gain came afterward. Answering took 9.2s instead of 29.6s, 20.4 seconds less, because the script added up the payouts in code and printed the total, leaving the model only to report it. The whole job finished about 11 seconds sooner, though timings vary between runs.